**Architecture decision record: a thin internal wrapper around the `anthropic` Ruby gem**

**Context.** Several of our Ruby services call the Claude API. We will give them a small shared module built on the Anthropic Ruby SDK.

**Decision 1: threads share the client, and nothing else by default.** `Anthropic::Client` is threadsafe, so the module hands all threads the same instance. The guarantee stops at that class. The SDK's remaining classes have no locks on their underlying data structure unless otherwise specified, so the module returns response objects to the caller and never caches them across threads.

**Decision 2: forks wait for quiet.** Fork safety holds only when no HTTP request is in flight on the client. Services that fork must do it at a moment when every call has returned.

**Decision 3: undocumented endpoints go through the client.** We will not write raw HTTP calls. `anthropic.request` accepts `method:`, `path:`, `query:`, `headers:` and `body:`, and it retains authentication, retries and the like:

```ruby
response = anthropic.request(
  method: :post,
  path: '/undocumented/endpoint',
  body: {"hello": "world"}
)
```

**Decision 4: tracing is left to OpenTelemetry.** Each service registers an OpenTelemetry tracer provider. With one registered, the SDK emits a span (a trace record) for every request it sends, and we can send those spans to our observability platform.

**Decision 5: every gem update runs the type checker.** The package follows SemVer, yet it classes improvements to its non-runtime `*.rbi` and `*.rbs` type definitions as non-breaking. Our module's signatures are therefore rechecked on minor and patch updates too.